**Q: I've gone through the `find`, `get_` and `list_` tools in the Ex Parte connector for Claude. Are there any others I've missed?**

Five tools fall outside those groups. The Ex Parte connector also includes `download_document`, `load_context`, `read_context`, `read_context_file_page` and `bookmark_status`. They belong to the same connector that lets Ex Parte Enterprise users research U.S. patent litigation in Claude, get source documents, read passages with page references, and save useful items when the optional bookmark permission is granted. The usual conditions hold: MCP must be enabled for the Enterprise account, and record permissions and document availability apply.